The docx skill in the resume-generator demo of anthropics/claude-agent-sdk-demos prescribes two sub-steps for every batch of tracked changes. In the first, "Map text to XML", Claude greps `word/document.xml`, the file with the main document contents, to verify how the text is split across `<w:r>` (run) elements. In the second, "Create and run script", Claude writes a script that finds nodes with `get_node`, implements the changes and then calls `doc.save()`. Patterns for these scripts are in the "Document Library" section of `ooxml.md`.